Adding a second Azure subscription for Claude calls through Microsoft Foundry means checking its retention status separately. Zero data retention that the first subscription already has won't carry over, and neither will zero data retention set up on a Claude Console organization. Until Anthropic enables legacy zero data retention (Legacy ZDR) for the second subscription itself, Legacy ZDR is off there.